A reporter for a student newspaper is writing about whether her college should give everyone on campus an AI assistant. Her editor wants names: which institutions had campus-wide access to Anthropic's university product at the start, and what else came with the launch?

The product is Claude for Education, a version of Claude tailored for higher education institutions. At launch, three institutions had campus-wide access: Northeastern University, the London School of Economics and Political Science, and Champlain College. The launch included two other things that she can list, a feature called Learning mode and new programs for students. Anthropic announced all of this in the post "Introducing Claude for Education." Those three names describe the launch, so her article should present them as the institutions that had campus-wide access when the product was introduced.